The real tools for a pottery studio's kiln scheduler are weeks from finished, yet the developer wants to check today that Claude can reach something on his private machine. A tiny stand-in is enough.

The quickstart for MCP tunnels on Claude Platform (research preview, access by request) supplies one: a sample MCP server in Python, saved as `hello_server.py`, that offers a single tool.

```python
from mcp.server import MCPServer

mcp = MCPServer("hello-server")


@mcp.tool()
def hello(name: str = "world") -> str:
    """Say hello to someone."""
    return f"Hello, {name}!"


if __name__ == "__main__":
    mcp.run(transport="streamable-http", host="0.0.0.0", port=9000, stateless_http=True)
```

`MCPServer` is imported from `mcp.server`, and the `@mcp.tool()` decorator turns `hello` into a tool. The server starts with the `streamable-http` transport on host `0.0.0.0` and port 9000, with `stateless_http=True`.